A systems reviewer is vetting an integration before her department adopts it. Her first question is whether Claude, once linked to Filevine, could remove anything or only read it.

The tool list for the Filevine API Connector in the Claude marketplace shows that it is not limited to reading. Among its tools, the named operations it exposes, three begin with `delete_`:

```
delete_Collections_TaskflowButtons
delete_Projects_Forms_TaskflowButtons
delete_fv_app_tasks
```

Two of those refer to Taskflow buttons and one refers to tasks. Alongside them, the listing has two retrieval tools for Taskflow buttons:

```
get_Projects_Collections_TaskflowButtons
get_Projects_Forms_TaskflowButtons
```

Her review should record that deletion tools are listed, and also that the connector performs supported Filevine API operations while respecting the permissions and access available to the connected user.